Which beta header a memory-related request uses in Claude Managed Agents depends on what the request acts on. Creating, listing or archiving a memory store (the public beta container for text that persists across sessions) acts on the store and goes under `agent-memory-2026-07-22`. Giving a session access to that store is different: the call is made on the session, even though a `memstore_...` ID appears in it. Such a request still goes under `managed-agents-2026-04-01`.